A veterinary clinic's appointment assistant, written with the Anthropic TypeScript SDK, reads from a Model Context Protocol (MCP) server. The developer notices an inconsistency. When a prompt from that server contains a resource link, the program throws. When one of the server's tools returns a resource link, nothing is thrown and the conversation carries on.

Both outcomes are expected, because the SDK's MCP helpers treat values that the Claude API doesn't support in two ways. A resource link and an unsupported MIME type are examples of such values. The converters `mcpMessages()` (for prompts) and `mcpResourceToContent()` (for resources) throw `UnsupportedMCPValueError`, so the calling code has to handle it. A tool wrapped by `mcpTools()` is different: the beta `toolRunner()` method, which runs tools and passes results back, sends Claude a tool result with `is_error: true` in place of the value.

The helpers are imported from `@anthropic-ai/sdk/helpers/beta/mcp`.